**`client.messages.create` for Agent Skills: no beta header**

`client.messages.create(...)` is the SDK method for Claude Messages API requests that use Agent Skills, the instruction-and-file bundles that Claude loads for tasks such as building a spreadsheet. The call carries no beta header. The endpoint that lists the available skills, `GET /v1/skills`, needs none either. This Python request enables `xlsx` on Claude Opus 5.6:

```python
client.messages.create(
    model="claude-opus-5-6", max_tokens=16000,
    container={"skills": [{"type": "anthropic", "skill_id": "xlsx", "version": "latest"}]},
    tools=[{"type": "code_execution_20260521", "name": "code_execution"}],
    messages=[{"role": "user", "content": "Build a monthly sales spreadsheet"}],
)
```